**If I lock down read access to Secrets in the sandbox namespace, is my Claude Managed Agents environment key safe?**

That closes one path of several. Whoever holds the environment key can read every session in its environment and post tool results to it. In the Kubernetes namespace that holds the `cma-sandboxes` release, each of these rights can give its holder the key:

- Reading or changing Secrets. The Secret with the key also holds `ANTHROPIC_BASE_URL`, which decides where the dispatcher sends the key.
- Creating pods, or any object that makes pods.
- Changing a running pod.
- Running a command in the dispatcher's pod, or adding a debug container to it.

Grant every one of them to as few people and service accounts as you can.